**Q: So one turn fell back to another model, fine. But now the next few turns come from that model too, with no refusal in sight. Am I paying for both each time?**

You're seeing sticky routing, part of the Claude API's server-side fallback beta, and you aren't paying twice. Once a fallback model has answered, later requests for the same conversation that set `fallbacks` are sent directly to it. The model you requested is not run, so it is not billed.

The settings that apply are those in that model's entry in `fallbacks`. You can recognize such a turn in the response: it has no `fallback` blocks, and `usage.iterations` contains a `fallback_message` entry but none for the requested model.